Tomás runs IT for a logistics firm and is reviewing a Claude Cowork plugin that a dispatcher built to connect to a hosted scheduling service. He notices an access key typed straight into a configuration file, a server address that begins with plain HTTP, and an agent granted every available tool.

Each finding matches one of the three security best practices in the create-cowork-plugin skill, published in Anthropic's knowledge-work-plugins repository on GitHub. The first is to use environment variables for credentials, so the key should come out of the file. The second is to use HTTPS for remote servers. The third is least-privilege tool access, which means granting only the tools a component needs. The skill's implementation guidelines add that the environment variables required by MCP configs should be documented in the plugin's README.